LlamaIndex is a data framework for applications built on large language models (LLMs), aimed at those that benefit from context augmentation. Its code is hosted on GitHub in the repository `run-llama/llama_index`, and its documentation is at https://docs.llamaindex.ai/en/stable/. Anthropic's Claude Cookbooks repository, `anthropics/claude-cookbooks`, describes the framework in these terms in the README of its `third_party/LlamaIndex` folder, which holds cookbooks for building LLM applications using Anthropic and LlamaIndex.